**Q: Code review question. A colleague's follow-up request to Claude repeats Claude's own earlier response. That looks redundant to me, since Claude wrote it. Should it be cut?**

Keep it. In Claude API tool use, the response that contained the tool call goes back in the follow-up request so that Claude has the full history when it writes its answer. It is sent as `{"role": "assistant", "content": response.content}` and sits between the original user message and the user message holding the `tool_result` block. The Python SDK's `response.content` can be passed as it is, and it includes the `tool_use` block whose `id` the result refers to.

```python
messages = [
    {"role": "user", "content": user_request},
    {"role": "assistant", "content": response.content},
    {
        "role": "user",
        "content": [
            {
                "type": "tool_result",
                "tool_use_id": tool_use.id,
                "content": json.dumps(result),
            }
        ],
    },
]
```